**Sending a sum back to Claude from Go**

Adding 15 and 27 gives an integer, but a tool built for the Claude Go SDK's beta tool runner (the helper that manages tool calls and results) delivers that number as text. The function reads its operands from the typed struct that arrives after the `context.Context` parameter, formats the total with `fmt.Sprintf`, and places it in an `anthropic.BetaTextBlockParam`. A second return value, of type `error`, is `nil` here. The first has the type `anthropic.BetaToolResultBlockParamContentUnion`.

```go
return anthropic.BetaToolResultBlockParamContentUnion{
	OfText: &anthropic.BetaTextBlockParam{Text: fmt.Sprintf("%d", input.A+input.B)},
}, nil
```